A backend engineer who routes support queries to language models is stuck on cost. The large model is wasted on easy questions, yet the small one stumbles on the rare hard case. She wants one setup that handles both.

In Anthropic's Delight.ai case study, Clara Park, a software engineer on Sendbird's AI/ML team, described a Claude capability built for this split: the advisor tool. As she explained it, a faster, cheaper model does the work from beginning to end. When that model meets something too complex to solve alone, it pauses and consults Opus, receives a plan or a correction, and then carries on. Park put the division of labor this way: "Opus only steps in at the hard moments, not for every response."